Kubernetes MCP sits next to Docker MCP under Containers & DevOps in the MCP server reference of the claude-automation-recommender skill (claude-code-setup plugin, anthropics/claude-plugins-official). The file lists this Model Context Protocol (MCP) server as best for Kubernetes cluster management. It is recommended when a project has K8s (Kubernetes) manifests, for deploying and scaling pods; when it has Helm charts, for package management; and for cluster debugging, through pod logs and status.